A `### Site:` block in the Claude for Manufacturing config profile holds overrides, values such as timezone, shift pattern, production day start, vocabulary or capability that win for that site only. Values in the top-level block are shared. Whatever a site block does not restate is inherited:

```markdown
### Site: Brantford

- **Timezone:** America/Toronto
- **Shift pattern:** two 12s - 06:00, 18:00
- **Production day starts:** 06:00
```

In this example Brantford sets its own timezone, shift pattern and day boundary, and takes its vocabulary and capability from Fairview, the default site.